A progression from supported access to independent analysis organizes the tiers Claude writes for a differentiated English language arts lesson, with everyone reading the grade-level text. Sentence supports, annotation guides, pre-taught vocabulary and chunked reading carry Below students to scaffolded production. At-level students do the task as it was designed. Above students go past retrieval into evaluation, author's craft, cross-text connection or generative production. The tier definitions come from the ELA reference of Anthropic's `k12-lesson-differentiation` skill.